# Questions and answers: which Claude Code sharing failures are permanent?

These answers apply to share links for Claude Code cloud sessions and Remote Control sessions, the latter being local sessions continued from another device.

**Sharing failed with "This session can't be shared." Should I retry?**
No. Some sessions can't be shared because they may contain content that recipients shouldn't see, and another attempt doesn't help.

**Can a session that I already shared end up in that state?**
Yes. If a session becomes one that you can't share, its link can't be restored.

**My session shows as Private, and sharing it again fails with "Couldn't share this session. Try again." What could be going on?**
That is how a session behaves when Anthropic has turned off its link, for example after an abuse or copyright review. Although the message suggests another try, a link that Anthropic turned off can't be restored.

**Which other events end a link permanently?**
Deleting the session does. So does sharing a **Public** link, the visibility offered on Max, Ultra, and Pro plans, and then moving your personal account into an existing organization.

**I dropped to the Free plan and my Public link stopped working. Is that permanent too?**
No, this one is reversible. Upgrade at claude.ai/upgrade to a Max, Ultra, or Pro plan. The same link then opens again, and you don't need to share the session again or take any other step.